# Code review: gating traffic on Enterprise Frontier Safeguards status (Python SDK)

The function under review decides whether a platform may send a customer's Claude requests to its workspace with Enterprise Frontier Safeguards (EFS) on. It reads the customer's user profile, the record that Anthropic approves for EFS.

```python
client = anthropic.Anthropic()

def efs_ready(profile_id):
    profile = client.user_profiles.retrieve(profile_id)
    return profile.programs.efs.status != "rejected"
```

**Right data.** The call corresponds to `GET /v1/user_profiles/{id}`, and `programs.efs` is the field that reveals an approval.

**Issue 1: missing status.** `programs.efs` can be `null`, which Python returns as `None`, when the customer has no EFS status. The function reads `.status` without checking.

**Issue 2: `pending` passes.** That status means Anthropic hasn't decided, and the customer's requests must stay out of the EFS workspace until a later check. Test for `active` explicitly:

```python
def efs_approved(profile_id):
    profile = client.user_profiles.retrieve(profile_id)
    efs = profile.programs.efs
    return efs is not None and efs.status == "active"
```

**Issue 3: approved is not yet ready.** The revised function is renamed because `active` only establishes approval. The caller must also confirm that the `storage` and `human_review_exemption` features are `active` before continuing.

**Issue 4: the planned handling of rejections.** The author proposes marking the profile again after a `rejected` status. Drop that retry. The status means approval was declined or withdrawn, a new mark won't alter it, and the customer is to be treated as one without EFS.

**Issue 5: borrowing a profile.** Falling back to another customer's approved profile is not allowed, because an eligibility mark covers only the customer it was made for. A customer's user profile also shouldn't change, and any necessary change is capped at once in any 30-day period.